# Worked Example: A Setup Command That Takes an Argument and Asks Questions

The command-development skill, part of the plugin-dev plugin in Anthropic's `anthropics/claude-plugins-official` repository, has a reference on interactive commands. It recommends letting a single Claude Code slash command collect input in two ways. Values the user already knows arrive as command arguments. Complex choices that need explaining are put to the user through AskUserQuestion, a tool that presents questions with labeled, described options while the command runs.

The skill's example starts with the known value, a project name:

```markdown
---
argument-hint: [project-name]
allowed-tools: AskUserQuestion, Write
---

Setup for project: $1

Now gather additional configuration...

Use AskUserQuestion for options that require explanation.
```

In the frontmatter, `argument-hint` names the expected input and `allowed-tools` lists AskUserQuestion and Write. The body picks up the project name through the positional argument `$1`, then turns to AskUserQuestion for the remaining configuration.

A second snippet shows which decisions belong in questions:

```markdown
Project name from argument: $1

Now use AskUserQuestion to choose:
- Architecture pattern
- Technology stack
- Deployment strategy

These require explanation, so questions work better than arguments.
```

Architecture pattern, technology stack and deployment strategy are asked interactively because each one calls for explanation before the user can pick.

Suppose the command runs, shows the project name, and then no questions appear. The skill's troubleshooting advice gives three checks for that case. Confirm that AskUserQuestion is present in `allowed-tools`, as it is in the frontmatter above. Look over the question format for errors. Make sure the options array contains 2-4 items.